To see which network policy is in effect for its sandbox, an agent running under NVIDIA OpenShell (v0.1.2) asks an API that is local to that sandbox and receives the effective policy formatted as YAML. The OpenShell Policy Advisor guide gives the API's address as `http://policy.local` and names the endpoint for the current policy:

```
GET /v1/policy/current
```